AI Fluency for Scientists, the beta Claude Academy course, has learners build three things. One is a workspace where Claude already knows their research, so they can stop explaining it. Another is an agent that finds the new papers in their field and reports to them every week. The last is a five-task benchmark that shows whether a new model is better at their own work.